**I already have notification settings and hooks in Claude Code. Does agent view need its own configuration, and can a hook catch its events?**

No separate setup is needed. Agent view, the research-preview screen opened with `claude agents`, sends notifications about local background sessions while it's open, and it uses the same `preferredNotifChannel` setting as the rest of Claude Code. Whatever channel you chose there applies.

For automation, those notifications also fire the `Notification` hook with one of two types: `agent_needs_input` or `agent_completed`. Scheduled sessions such as `/loop` sessions are a partial exception, since they notify only when they need your input.